The `tags.claude_apps` value for usage inside a project is `null` when that project had no value for the tag. This field reports chat and session tags in Claude Platform's Usage and Cost Analytics API (beta header `analytics-usage-cost-2026-08-24`). A value that the chat or session had before moving into the project doesn't change the result: usage in that project is still listed with no value. Such rows are expected, including for a required tag.